IMDS, the Azure Instance Metadata Service, hands a VM or VM Scale Set the Microsoft Entra JSON Web Token (JWT) for its attached managed identity. In Claude API federation, this JWT is what the workload later exchanges with Anthropic for an access token. The token request has three fixed parts:

```text
URL:          http://169.254.169.254/metadata/identity/oauth2/token
Header:       Metadata: true
API version:  api-version=2018-02-01
```

App Service, Functions and Container Apps cannot reach IMDS and use a different endpoint.